**Our team keeps dependencies to a minimum, and I'd rather not add a validation library just to call `client.messages.parse()` in TypeScript. Is there a lighter route to schema-shaped output from Claude?**

Yes. The Claude TypeScript SDK ships a helper, `jsonSchemaOutputFormat()`, that takes an ordinary JSON schema object, so Zod never has to be installed. Wrap the schema in it and set the result as `output_config.format`. This uses structured outputs, the feature that makes Claude's response follow a schema sent with the request, and the API returns a response that conforms to your schema.

```typescript
import { jsonSchemaOutputFormat } from "@anthropic-ai/sdk/helpers/json-schema";

const client = new Anthropic();

const response = await client.messages.parse({
  model: "claude-opus-5-6",
  max_tokens: 1024,
  messages: [{ role: "user", content: "Extract the city: The parcel ships to Lisbon." }],
  output_config: {
    format: jsonSchemaOutputFormat({
      type: "object",
      properties: { city: { type: "string" } },
      required: ["city"],
      additionalProperties: false
    } as const)
  }
});

console.log(response.parsed_output);
```

One trade-off: unlike `zodOutputFormat()`, this helper doesn't validate the response.